A system administrator turns on a strict setting, then enables an unrelated feature, and later suspects the strict setting is no longer in force even though the file still says it is. One explanation is what the Claude Security plugin's configuration interaction audit calls a normalization write: code in which one configuration option's value rewrites another's.

The audit names this a frequent source of connections between options. Its reason is that every later read of the rewritten option sees the overridden value, and nothing marks that an override happened. When Claude builds its interaction map of options, such a write connects the two options, and the connection is recorded with the code that makes it. The audit also applies normalization writes when it works out the condition under which a security check runs, and it states that condition in the values the operator set.